**Restricting which plugin MCP servers sessions may connect**

To control the MCP servers that plugins bring into Cowork, Chat and Code sessions, an administrator of a third-party (3P) Claude Desktop deployment can supply an allowlist matched against server URLs. Leaving it empty admits no plugin server. Organization plugins and the servers in `managedMcpServers` still connect alongside it, and the allowlist applies even if `managedMcpServers` has no entries. Once it is set, only organization plugins have their MCP servers started on the device. Introduced on 2026-09-17 in v2.2553.0, the key is `allowedPluginMcpServers`.